Aisha administers her nonprofit's Claude organization. She never added a certain service account to the default workspace, yet a lookup returns a membership for it, and she wonders whether a colleague added it without telling her.

The `implicit` field settles it. For the default workspace, Get Service Account Workspace Member (Claude API, beta organization API) returns the implicit membership, marked `implicit: true`, when no explicit membership exists. If the account was explicitly added, the endpoint returns that explicit membership with its assigned role instead.

```
GET /v1/organizations/workspaces/{workspace_id}/service_accounts/{service_account_id}
```

Aisha passes the default workspace's ID, authenticates with an OAuth access token that has the `org:admin` scope (Admin API keys do not work here), and reads the response. Seeing `"implicit": true` tells her there is no explicit membership for that account in the default workspace.